**`experimental.monitors` in a Claude Code plugin manifest**

`experimental.monitors` is the key in a Claude Code plugin's manifest, `.claude-plugin/plugin.json`, that declares monitors, which are shell commands Claude Code keeps running as background processes. It accepts two forms: a path to a `.json` file, or the array of monitor entries written inline. The key is optional, and when it is left out, Claude Code loads `monitors/monitors.json` if the plugin has that file.

```json
{
  "experimental": {
    "monitors": "./config/monitors.json"
  }
}
```